Filling in an optional field on a Claude API request in Rust comes down to knowing the field's name, since Anthropic's beta `anthropic` crate gives each optional field a setter with that same name. A system prompt is therefore `params.system("Answer in one sentence.")`. Spelling out the fields in a struct literal fails at compile time. When a type demands several required fields, start with its `builder()` and finish with `build()`.